**Checking that Mantle is active in Claude Code**

Seeing `Amazon Bedrock + Amazon Bedrock (Mantle)` in Claude Code means two providers are active together: the Amazon Bedrock Invoke API and Mantle, the Bedrock endpoint with the native Anthropic API shape. A provider line of `Amazon Bedrock (Mantle)` confirms that Mantle is active. Both strings appear in the output of `/status`, which is the command to run inside Claude Code after setting `CLAUDE_CODE_USE_MANTLE=1` to verify that the change took effect.